**The Year-End 1099 Example in Anthropic's Small Business Plugin**

Anthropic's Small Business plugin, kept in the GitHub repository anthropics/knowledge-work-plugins, includes a skill named tax-season-organizer. Among that skill's reference files is `year-end-1099.md`, a worked example built on sample data. Its fictional business owner, Marcus, runs a digital marketing agency and asks Claude: "I need to send out my 1099s — can you pull together a list of who needs one?" The tax year is 2024.

The example answers in four steps. It first gathers contractor payments from every available payment system. It then aggregates those payments and removes duplicates so that each payee has one total. The third step tests each total against a USD 600 threshold and checks whether a W-9, the IRS form collected from a contractor before filing, is on file. The last step hands Marcus a 1099 prep list.

Two systems supply the data for the first step. QuickBooks provides, for January 1 to December 31, 2024, each vendor's name, the total paid, whether the vendor is marked 1099 eligible and whether an EIN or SSN is on file. PayPal provides the goods & services payments sent during 2024. Stripe is not connected and is skipped.

The finished list has five parts: a summary with counts, a table of candidates for Form 1099-NEC (payee, total paid, sources, W-9 status and notes), an action list for missing W-9s, a note about PayPal as a payment processor, and a checklist of next steps for the accountant. Its header reads "For review by your accountant · Not tax advice." The plugin's README gives a similar warning: the plugin does not provide financial, tax, legal or HR advice, and the owner, along with a qualified professional where appropriate, should review outputs before use.